`$.ui.notify` is a method for mods, the Claude Code plugin code that calls `$` methods and renders interface elements, added in version 2.1.295. It raises a native notification through the user's own notification setting and says which channel sent it. The same release added children to a mod's `Button`: strings and `Text`. With them, a row of a list is one pressable that has a chip or a dim detail inside.